**Commands to delete the `_upgraded` database**

*Restore of self-hosted Claude Managed Agents is done and we no longer need the records written since the backup. Exact commands for removing the leftover database? We run Kubernetes in one place and Compose in another.*

On Kubernetes, log in to the `postgres` database as a database administrator and run this, with your database name in place of `<database>`:

```sql
DROP DATABASE <database>_upgraded;
```

On Docker Compose, run this from the old Compose directory:

```bash
docker compose exec -T postgres sh -c 'psql -U "$POSTGRES_USER" -d postgres -c "DROP DATABASE ${POSTGRES_DB}_upgraded"'
```

Either command permanently removes the `_upgraded` database, which holds what clients wrote between the backup and the restore. Confirm that nobody needs those records before you run it.